Nightly tests and morning triage are examples of work that should happen whether or not a Claude Code session is open. The features that start new turns automatically, namely `/goal`, `/loop` and Stop hooks, don't cover this case, because their job is to extend the session you already have. To run such work independent of an open session, schedule it as a cloud scheduled task or a Desktop scheduled task.